**`run_spawn_lead()` and `print_trace()` in the notebook**

`run_spawn_lead()` is the async function that runs the dynamic subagent demo in the Claude Cookbook recipe "Async multi-agent orchestration" (June 2026, Anthropic Python SDK). Awaiting it in a notebook cell returns the lead agent's final answer as a string. `print_trace()`, another function from the recipe, then prints how many times each agent called each tool.

```python
answer = await run_spawn_lead()
print(f"\n[lead final answer]\n{answer}\n\nTool-call summary:")
print_trace()
```